**Q: I was about to jump straight into prompt writing for my Claude content moderation feature. A colleague says that's premature. Is there prep work?**

Your colleague is right. Begin by writing sample content in two groups: posts that the system should flag and posts that it should let through. Deliberately add edge cases and difficult scenarios, the kind that a moderation system could plausibly get wrong, such as harmless figures of speech or threats phrased without violent words.

Once the samples exist, read back through them and use what you find to draw up a well-defined list of moderation categories. The order matters here: examples come first, and the categories are derived from reviewing them.